A crossword app sends a clue to Claude and streams a hint back to the solver. Its older code path still uses the OpenAI-compatible chat endpoint. The app stores nothing with Anthropic, and the developer would like its credential to be unable to manage uploads or other resources.

For a backend that signs in through Workload Identity Federation, exchanging an identity provider's JWT for a short-lived Anthropic token, the federation rule's `oauth_scope` sets the reach of the token. The fit here is `workspace:inference`. It grants the inference endpoints in the rule's workspace: Messages, including streaming and token counting, Models, and the OpenAI-compatible chat endpoint.

That scope is meant for workloads that only call Claude and never manage Files, Skills, or other resources. The broader `workspace:developer` scope includes Files and Skills, which the hint feature never touches. A call outside the token's scope returns HTTP 403.